An IT director hears that staff in marketing want to build their own small automations, and she fears a sprawl of tools nobody can see or account for. Cox Communications let such building happen and governed it. According to Anthropic's June 29, 2026 case study, Cox opened Claude Code to its broader workforce, and adoption reached roughly 2,500 people, more than half of them in non-technical roles. In this citizen development, employees built their own agents, separate from the enterprise systems built with Accenture; the marketing team, for one, used Claude Code to fill gaps those systems left. To keep the work from becoming shadow IT, Cox applied guardrails and maintained open visibility into usage and spend.